Sofia's support ticket list shows forty rows in a scrolling box. In Claude on a phone, agents see only the first few rows, and the rest is cut off with no way to reach it.

The list is an MCP App, an interactive interface in Claude's conversation, and it's rendering inline. On mobile, the host caps inline height and clips content that exceeds it. Vertical pans inside an inline app also go to the conversation, so an internal vertical scroll container can't be relied on there.

Sofia has two options. She can fit the inline app to its content height, for instance by showing a short summary of tickets. If agents need the whole list in a vertically scrollable viewport, the app should request fullscreen presentation with `ui/request-display-mode` instead of rendering inline.